**My guess is the themes in the review-reputation sample report are just a list of complaints. Is that all they are?**

They include praise too. In the example report for the review-reputation skill in Anthropic's small-business plugin, Okonkwo Mechanical gets three themes, each with a signal count: parts waits with no updates (11 signals), scheduling double-bookings (6), and the techs themselves, consistently praised (9). Verbatim customer quotes back every theme, tagged with where and when they appeared, plus stars for reviews:

> "Great install, terrible scheduling. Two reschedules." — [Yelp, 3★, Jul 2]

A quote from Gmail or a HubSpot ticket carries a date and no stars. With positive and negative themes side by side, the report concludes that the rating drop is not about the work: every low review in the window concerns waiting or scheduling.